Claude Tag's data-question use case serves teams who answer questions from a data warehouse. A data warehouse here means the database where analytics tables live, such as BigQuery or Snowflake. Someone asks a question in Slack, and Claude Tag turns that question into a query and a chart. For this to work on warehouse data, the Slack channel must have a data warehouse connection, which runs the queries.